**More care for one difficult job**

A database migration has failed in a confusing way, and Hannah wants her usual debugging subagent in Claude Code to work harder on it this one time. Her plan is to edit the subagent's definition file and revert the edit afterward.

No edit is needed. Hannah can ask Claude to run the subagent at a specific effort level, and Claude can pass an `effort` parameter for that invocation. The parameter overrides the `effort` field in the definition, and it stays in effect when the subagent is resumed later.

Three conditions apply. The per-invocation parameter requires Claude Code v2.1.292 or later. It is for non-fork subagents, so it doesn't cover forks. And the `CLAUDE_CODE_EFFORT_LEVEL` environment variable takes precedence over both the parameter and the field, so if Hannah has set that variable, its level is the one used.